The `tunnel-setup` Secret on a Helm install of a Claude Enterprise MCP tunnel is deleted during the cleanup that follows a corrected tunnel domain or ID. Its deletion belongs to the first cleanup step, the one in which an Owner revokes the setup tokens obtained for the correct tunnel. If any such Secret exists, remove it then. Research preview tunnels follow this procedure only when they run release 3.0.0 or later.